# Design note: mirroring a Claude API memory store to local files

**Goal.** Keep a local folder in step with a memory store, the Claude API's beta container for text documents called memories, while downloading as little text as possible.

**Index by `id`.** Each memory has a `mem_...` ID that survives a change of path, and it is the value that retrieve, update and delete calls require. The mirror therefore keys its records on the ID and treats the path as an attribute. A known ID at a new path is a rename.

**Scan with the basic view.** The `view` query parameter controls whether responses include `content`. Listing with `view=basic` leaves the text out but still returns `content_sha256` and `content_size_bytes`, because both are populated under every view. Listing with `view=full` was rejected for scanning, since it caps `limit` at 20 items per page.

**Compare hashes locally.** `content_sha256` is the SHA-256 digest of the UTF-8 content bytes, written as 64 lowercase hex characters. The server applies no normalization, so the mirror hashes the exact bytes:

```python
import hashlib

def local_digest(text: str) -> str:
    return hashlib.sha256(text.encode("utf-8")).hexdigest()
```

Only memories whose digest differs are retrieved. The same digest can serve as the value of a `content_sha256` precondition when the mirror sends an update.

**Record the version.** The mirror also saves `memory_version_id`, the `memver_...` ID of the version holding current content. Versions have no "latest" marker, so this field is how the mirror recognizes the current one.